Bringing more of Claude into an asset manager's investment process was the subject of an announcement dated September 10, 2026. Two companies made it together: Anthropic and the global investment management firm T. Rowe Price. What they announced was an expansion, extending Claude across the investment organization of T. Rowe Price, where it supports both research and the building of investment tools.